**Who controls rate limits on Claude Models on Google Cloud (Anthropic managed)?**

*I've run Google Cloud workloads for years and figured throughput for Claude would be Google's to decide. Is it? We also expect traffic to climb quickly after launch.*

Anthropic manages the rate limits for Claude Models on Google Cloud (Anthropic managed), even though you reach the API through your Google Cloud project. Requests for higher limits therefore go to Anthropic.

For your launch, plan around a second constraint: ramp limits. A ramp limit caps how fast your Anthropic organization's token usage on a given model can grow. The organization in question is the one that account setup creates for your Google Cloud project. Your traffic plan has to account for the speed of growth on each model as well as the peak you eventually reach.